**Q: What kinds of things can a permission point at in `anthropic_beta_rbac_role_permissions`?**

There are five kinds. This data source belongs to the Anthropic Terraform provider (`anthropics/anthropic`, public beta) and lists an RBAC role's permissions in `items`. Each item's `resource` field says what the permission applies to, and its nested read-only attributes are `all_connectors`, `connector`, `connector_scope`, `connector_tool` and `organization`.

The provider's documentation describes `items.resource` as a tagged union, meaning a value that takes one of several shapes chosen by a tag: "`type` names the kind of resource and determines which identifier fields are present." A `connector` resource, for instance, carries `connector_id`, while an `organization` resource carries `organization_id`.